**I already pass `include_inherited=true`, and a model group is still missing for one workspace. I figured that flag returns everything.**

The flag doesn't return every group. On the workspace list endpoint of Claude's Rate Limits API, `include_inherited=true` adds groups whose limits the workspace inherits from the organization, and it leaves a group out for just two reasons:

- The group doesn't apply to that workspace. A model group applies when the workspace can access at least one of its models.
- The organization has no limit set for the group.

The lack of a workspace override isn't an explanation here. That accounts for missing groups only in the default response, where `include_inherited` is `false` and only overrides are listed.